A user who wants an app explored and its test cases written can start what Qlane calls a QA baseline. Someone holding a diff can instead have it turned into a test plan, and starting a test run is a third option. All three are capabilities that the Claude marketplace listing gives for the Qlane connector.